Signing and joining are split between two parties when a React Native app enters a Zoom Video SDK session, according to the partner-built Zoom plugin in the anthropics/knowledge-work-plugins repository. Joining is the mobile app's job, and the app does it with a tokenized config. Signing happens earlier and on the backend, as the first step of the plugin's typical flow. What the backend signs is a short-lived JSON Web Token, named the Video SDK JWT in the plugin's React Native Video Sessions use case.